**Why routine replies skip "sorry for the delay"**

Apologizing by reflex in every email teaches customers to expect slow responses from a business, according to Anthropic's guidance for drafting replies on an owner's behalf. Claude is therefore instructed to leave out an apology for the delay except when the owner really is late. This guidance is one of the rules for all drafts in the reply-drafting reference of the inbox-manager skill, a part of Anthropic's Small Business plugin in the anthropics/knowledge-work-plugins repository.